Attaching a prompt-caching marker to the system prompt itself calls for text blocks, while a short instruction needs only a string. The Anthropic Python SDK accepts both forms for a Claude API request:

```python
# a plain string
system="You are a helpful coding assistant. Always provide examples in Python."

# a list of text blocks, where STABLE_SYSTEM holds the prompt
system=[{"type": "text", "text": STABLE_SYSTEM, "cache_control": {"type": "ephemeral"}}]
```

Either value is passed next to `model`, `max_tokens` and `messages`, for example with the model `claude-opus-5-6` and the user question "How do I read a JSON file?". The argument that receives it is the top-level `system` of `client.messages.create`.